**Q: My devs complain that Claude Code sends them back to the browser login every hour. Our IdP can't issue refresh tokens. Any fix on the Claude apps gateway?**

Without refresh tokens the gateway can't renew sessions silently, so developers re-run the browser login whenever their session expires. You can make that less frequent by raising `session.ttl_hours` to `8` or `12` in `gateway.yaml`:

```yaml
session:
  ttl_hours: 8
```

There is a security trade-off. A user you disable in the identity provider keeps access until the longer time-to-live (TTL) has elapsed, which is up to 8 or 12 hours depending on the value you set.